**Two calls are blocking and only one has been answered**

Suppose a Claude Managed Agents (beta) session has paused on two things: a custom tool that awaits your result, and an MCP tool call that a permission policy wants confirmed. Answering one doesn't finish the job, since the pause lifts once every blocking call is resolved. To catch all of them, a client has to watch for each event type that can report a tool call. The custom tool shows up as `agent.custom_tool_use`, the MCP call as `agent.mcp_tool_use`, and the remaining type is `agent.tool_use`.